Noor, a recruiter, gets an error in her mailbox saying the company's gateway didn't allow her request. Her habit with any login-sounding problem is to sign out and back in, and she is about to do that. She has weeks of saved Claude conversations about candidate scheduling.

She should hold off. In Claude for Outlook, a 401 error starts with "Your organization's gateway didn't allow this request (HTTP 401)." on an LLM gateway, or "Your organization's Foundry setup didn't allow this request (HTTP 401)." on Microsoft Foundry. Some gateways return 401 when a key or team isn't allowed to call the model. Logging out doesn't help in that case, and it deletes saved Outlook conversations.

Noor can select Copy error details and send the text to IT. If the gateway limits each key or team to a list of models, IT adds the model ID to that list.